**What `--configure-git` and the Anthropic git proxy need from the host**

`--configure-git` and the Anthropic git proxy (`--use-anthropic-git-proxy`) are options for runners in Claude Code self-hosted environments, which run cloud sessions inside your network and are in public beta on Team and Enterprise plans. Both require git on the `PATH` and a writable `~/.gitconfig`. These requirements matter when a runner starts by hand but fails under a supervisor, the tool that restarts it, such as systemd or Docker. In that case, compare four things between the two launches: the user, the home directory, the `PATH`, and the memory limit.